**Q: Once our Claude API user profiles are live, is it set-and-forget, or should someone on the team own them?**

Plan for some upkeep. A user profile stands for one end customer, a customer who uses Claude through your product or platform, and two situations call for managing it after setup. One is a change in that end customer's details. The other is Anthropic restricting or banning one of your user profiles. That second case follows from the purpose of the feature: with user profiles, a restriction or ban can apply to a single profile instead of your whole organization. You also keep sending each profile's ID on every request you make for that customer.